Cost per run fell 13% and output tokens fell 39% on Anthropic's 20-issue triage job after a change to the prompt's closing instruction. The job ran on Claude Sonnet 5 with prompt caching enabled, three runs for each instruction. Its baseline told the agent to end with two lines, one giving a label and one giving a summary for the engineering team. The saving came from the final-answer format: the shorter variant asked for exactly one line.